`fmt.Println()` and `fmt.Printf()` write to standard output (stdout), which makes them off limits in a STDIO-based Model Context Protocol (MCP) server written in Go. Anything such a server prints to stdout corrupts its JSON-RPC messages, and the server breaks. The rule is absolute for STDIO-based servers: never call either function there, not even for a one-line log message like this one.

```go
// Bad in a STDIO-based MCP server
fmt.Println("Processing request")
```